**Q: I'm giving Claude the web fetch tool through the Messages API. Is there a way to control where the URLs it's allowed to fetch can come from?**

Yes. In the Claude Messages API, the `WebFetchURLSources` object sets which sources contribute to the set of URLs that web fetch may fetch. Each key is a tagged variant. The `user_input` key takes `all` or `none`. The other two keys are tool filters, and each takes one of four variants: `all`, `none`, `only` or `except`. With `only`, just the results of the tools you name contribute URLs. With `except`, every result contributes apart from those of the named tools. Any tool that a filter names must be declared in the same request's `tools[]`.